**Worked example: an extraction job that fails on Claude Sonnet 5.5**

A team pulls product names and prices out of catalog text with the Claude API. On Claude Fable 5 they defined a tool called `record_product`, whose input schema described the fields they wanted, and forced it with this `tool_choice`:

```json
{"type": "tool", "name": "record_product"}
```

No function ever ran. The team read the tool's input as their JSON result. They sized requests with `count_tokens` and submitted the work through Batches.

**Step 1: the failure.** After the switch to Claude Sonnet 5.5, the token-counting call returns a 400:

```
tool_choice: type "tool" and "any" are not supported for this model.
```

Skipping the count would not help, because the same rejection applies in Batches and on regular requests.

**Step 2: checking other models.** The restriction belongs to particular models. Claude Fable 5 and Claude Opus 5 accept forced tool use. Claude Sonnet 5.5 rejects it, along with Claude Sonnet 5.6, Claude Opus 5.5, Claude Opus 5.6, Claude Fable 5.1, Claude Fable 5.2, Claude Mythos 5.1 and Claude Mythos 5.2. Moving to any model on that list would reproduce the error, and so would changing the value to `{"type": "any"}`.

**Step 3: choosing the replacement.** The `auto` and `none` values remain valid on Claude Sonnet 5.5, but `auto` does not guarantee that `record_product` is called. Since the forced call existed only to extract JSON, the fitting feature is structured outputs. The team removes the forced `tool_choice` from both the counting and batch requests and asks for the JSON through `output_config.format`.